An operations lead at a boutique investment bank notices that each of her three deal teams uses a different slide design. She wonders whether one set of instructions can cover filling all of them with research data, or whether each design needs its own rules.

One set is enough in Anthropic's GitHub repository anthropics/financial-services. Its Pitch Agent plugin has a pitch-deck skill with a reference file titled Content Mapping Reference, stored at `plugins/agent-plugins/pitch-agent/skills/pitch-deck/reference/slide-templates.md`. The file gives guidance for mapping source data to the sections of a pitch deck template. It describes the process as template-agnostic, meaning that its principles apply regardless of the specific template design. The same guidance therefore covers all three of her teams' layouts.